**Q: When a user hits my Stop button I call `interrupt()`, and all the background agents die along with the current reply. I only wanted to stop the reply! Any way around that in the TypeScript Agent SDK?**

Set the `perTaskStopAffordance` option, which Claude Agent SDK for TypeScript 0.3.246 added. When it is set, `interrupt()` aborts only the current turn and keeps background agents and workflows running. Without the option they stop on interrupt, which is the behavior you're seeing.

One exception matters: for one-shot string prompts, background agents and workflows stop on interrupt as well. If your session was started that way, setting `perTaskStopAffordance` won't keep them alive.